Structured data extraction from 50+ popular websites is available out of the box through a set of pre-built agents, according to the marketplace listing of the Claude plugin that supplies them. MCP and the Nimble CLI are the two routes by which the toolkit reaches the cloud infrastructure behind it. That infrastructure belongs to Nimble, and the plugin in the Claude marketplace carries the same name, Nimble.